**Q: I found a Zoom folder in Anthropic's knowledge-work-plugins repo on GitHub. What is it, and does it have anything about splitting a meeting into smaller groups?**

That folder, `partner-built/zoom-plugin`, is the Zoom plugin, a Claude plugin for planning, building and debugging Zoom integrations. It does cover small groups. Zoom's feature for this is called breakout rooms, which let a host split meeting participants into smaller groups. The plugin's `meeting-sdk` skill includes a Breakout Rooms reference at `skills/meeting-sdk/references/breakout-rooms.md`. That document describes the SDK APIs for creating, managing and controlling breakout rooms programmatically, with a platform support table, a REST API example for pre-assigned rooms, and code for SDKs such as Web, iOS and Android.